`DeregisterAccountExternalStorage` is the `aws-external-anthropic` IAM action that lets a principal delete a storage destination for Enterprise Frontier Safeguards (beta) on Claude Platform on AWS. It doesn't delete your S3 bucket. One limit applies: once a workspace uses your bucket, the bucket is tied to that organization and you can't delete its storage destination.